**Code review: agent toolset settings for a Python Managed Agents service**

The change under review defines the built-in tools for a Claude Managed Agents agent in Python:

```python
tools = [{
    "type": "agent_toolset_20260401",
    "default_config": {"enabled": True},
    "configs": [
        {"name": "web_fetch", "enabled": False},
        {"name": "web_search", "enabled": False},
    ],
}]
```

**Comment 1, change requested.** The description says the server will evaluate each call, yet no permission policy is set. Neither the agent toolset nor MCP toolsets default to `auto`, the policy where the server weighs tool, input and session content and then runs, denies or pauses the call. It is the recommended policy for the agent toolset, so set it. The result enables all tools but the two web tools, under `auto`:

```python
"default_config": {"enabled": True, "permission_policy": {"type": "auto"}},
```

**Comment 2, no change needed.** The `configs` entries omit `type`, which is fine in a request. The server infers it, as it equals `name`. Responses always contain it, so a test comparing the response with these dicts should expect the extra key.

**Comment 3, no change needed.** Plain dicts limited to `name`, `enabled` and `permission_policy` continue to work in Python, as their equivalents do in TypeScript and Ruby. A port to Go, Java, C# or PHP would need per-tool types instead, as would older code in those languages that relied on one shared config type.

**Comment 4, optional.** To make shell commands wait for approval, add `{"name": "bash", "permission_policy": {"type": "always_ask"}}` to `configs`. The other enabled tools would remain on `auto`.